The founder of a thirty-person travel agency finds that her staff are reluctant to use the AI agents she has introduced, and several have asked for training. She wonders whether this is peculiar to her team.

The 2026 State of AI Agents Report suggests it is common at her scale. Asked about challenges encountered or anticipated in deploying AI agents, 51% of startups and small and mid-sized businesses (SMBs) cited employee resistance or training needs, against 38% of mid-market companies and 36% of enterprises. The report describes smaller businesses as significantly more likely to struggle with the human side of adoption. For startups and SMBs this was the most cited challenge, ahead of cost of implementation at 48%. The report expects faster time-to-value for organizations that handle change management alongside the technical work.